**How an MCP server signals that a request is not finished**

When a server that keeps no state for a tool cannot yet complete a client-initiated request, it is permitted to reply with an incomplete result. Two fields in that reply are optional: `inputRequests`, which asks the client for input, and `requestState`, which carries server context through the client. A reply can carry state without asking for anything:

```json
{
  "jsonrpc": "2.0",
  "id": 2,
  "result": {
    "resultType": "input_required",
    "requestState": "foo"
  }
}
```

The ephemeral workflow of Model Context Protocol proposal SEP-2322 (Multi Round-Trip Requests, created 2026-02-03, status Final) names this message `InputRequiredResult`.